An IT lead at a logistics company has spent weeks tightening Claude Code for her dispatch-software team. She has permission rules, hooks, a network policy, a short list of approved plugin sources, and trust prompts in place. A teammate asks to install a mod, which is a plugin that runs code inside Claude Code, and she assumes those layers will box it in.

They won't. None of these controls sandboxes a mod, and neither does safe mode. Once a mod is allowed to load, it runs as the user who installed it, with that person's access to files, processes, and the network. She has to decide which mods may run at all. To refuse users' mods, she sets `allowManagedModsOnly` to `true` on the built-in guard in managed settings, under `pluginConfigs` keyed by `cc-plugin-sec-default@builtin`.